**A 400 and a recurring 503 that point to the same place**

Two different failures send a Safety Cases API user to one suspect. In the first, a request for a flagged message keeps ending in 503. In the second, the request ends in 400 and carries the error code `cmek_key_disabled`, which reports an outright refusal. For the 503 case, the check applies if the workspace has its own key configured. The suspect in both is the workspace's customer-managed key.